Sensitive fields on a customer's page can be kept out of the agent's view during a Zoom Cobrowse SDK session. A developer names them by CSS selector in `maskCssSelectors`, for example `".pii-mask, #ssn"`, or by HTML attribute in `maskHTMLAttributes`, for example `"data-sensitive=true"`, and sets `maskType` to `"custom_input"` so that specific fields are masked. The zoom-cobrowse-sdk skill in the partner-built Zoom plugin (anthropics/knowledge-work-plugins) calls this feature privacy masking and places these keys under `piiMask`.

```javascript
piiMask: {
  maskType: "custom_input",
  maskCssSelectors: ".pii-mask, #ssn",
  maskHTMLAttributes: "data-sensitive=true"
}
```